Data lineage and citation is one of the illustrative discussion topics of the MCP Financial Services Interest Group (FSIG). It covers how clients can trace financial data returned through the Model Context Protocol (MCP) to its origin and preserve citations when presenting it. The group's example question asks whether a reader can trace a reported figure to the filing and reporting period it came from.